# Self-test: which value does each MCP tool receive?

In the Claude Messages API's MCP connector (beta), an `mcp_toolset` entry in `tools` configures the tools of one remote MCP server. Its `default_config` covers all of the tools, and its `configs` object, keyed by tool name, overrides that default for individual tools. Both accept two booleans. `enabled` defaults to `true`. `defer_loading` defaults to `false`; when it is true, the tool's description is not sent to the model initially, an arrangement used with the tool search tool for searching large tool sets.

**Question 1.** Is `search_events` deferred here?

```json
{
  "type": "mcp_toolset",
  "mcp_server_name": "google-calendar-mcp",
  "default_config": { "defer_loading": true },
  "configs": { "search_events": { "enabled": false } }
}
```

*Answer:* Yes. Its entry sets only `enabled: false`, so `defer_loading: true` comes from `default_config`.

**Question 2.** In the same toolset, are the unnamed tools on or off?

*Answer:* On. Nothing sets `enabled` for them, so the system default `true` applies, and they are deferred as well.

**Question 3.** List the state of every tool below.

```json
{
  "type": "mcp_toolset",
  "mcp_server_name": "google-calendar-mcp",
  "default_config": { "enabled": false, "defer_loading": true },
  "configs": {
    "search_events": { "enabled": true, "defer_loading": false },
    "list_events": { "enabled": true }
  }
}
```

*Answer:* `search_events` is enabled and not deferred. `list_events` is enabled and inherits `defer_loading: true`. Every remaining tool is disabled. This pattern is an allowlist combined with per-tool settings.

**Question 4.** State the rule behind these answers.

*Answer:* A value in `configs` outranks one in `default_config`, which outranks the system default.